Inserting headers into a discounted cash flow (DCF) spreadsheet can leave formulas pointing at the wrong rows, and that is the usual cause of #REF! errors in such a model. Fixing it takes one of two routes: rebuilding with the right row references, or beginning again and following layout planning. The problem is avoided by settling every row position first and writing formulas afterward. This diagnosis comes from the DCF Model Troubleshooting Guide (TROUBLESHOOTING.md) in the dcf-model skill of Anthropic's financial-services GitHub repository.